**Q: Which webhook tools does the AgentPhone connector have?**

The AgentPhone connector's listing in the Claude marketplace shows three webhook tools: `get_webhook`, `delete_webhook` and `list_webhook_deliveries`. A webhook is an endpoint that you supply yourself. In AgentPhone, which gives AI agents their own phone line, webhooks come up in the calls capability: you can drive a call with your own webhook as an alternative to placing it with the built-in AI that holds the conversation. The three webhook tools are listed alongside the connector's other tools, such as `make_call`, `buy_number` and `send_message`.